A manufacturer shares a Slack channel with one of its parts suppliers. The developer who maintains the Claude configuration finds that this channel now shows up in his channel listing, even though Claude is switched off there and manual changes are locked.

This is a specific behavior of Claude Tag read-only mode with Slack Connect channels, which are channels shared with another organization. Ordinarily, adding Claude to a channel in Slack doesn't set the channel up where Claude is off. For a Slack Connect channel it can, even with Claude off and read-only mode on, if Claude can't confirm that a full member of your organization added it.

When that happens, the channel stores the guest policy `restrict`. The developer can check the channel's `guest_policy` for that value. The Claude Tag API is in beta and open to Claude Enterprise organizations only.